Whenever Owen asks Claude Code to review a big pull request, the feedback clusters around one theme. He gets plenty on security and little on speed or missing tests, so he reruns the review with different wording.

A Claude Code agent team covers the angles at once. This experimental feature, enabled with `CLAUDE_CODE_EXPERIMENTAL_AGENT_TEAMS=1`, lets a lead session spawn teammate sessions. One reviewer tends to drift toward a single type of issue at a time, so Owen gives each teammate a separate lens, which also keeps them from overlapping:

```text
Spawn three teammates to review PR #142:
- One focused on security implications
- One checking performance impact
- One validating test coverage
Have them each review and report findings.
```

All three read the same PR through different filters. Once they finish, the lead combines their findings.